`allowed_hosts` is the list of permitted hostnames for a Claude Managed Agents cloud environment (beta, header `managed-agents-2026-04-01`). The Java and PHP SDKs spell it `allowedHosts`, and the C# and Go SDKs spell it `AllowedHosts`. Adding entries to it has no effect on the 400 and 403 sandbox-restriction errors that Claude API calls from a `limited` sandbox can receive. The Claude API itself issues those errors, so the calls have to be moved out of the sandbox.